After building a set of Claude instructions and commands for reconciling invoices, a freelance bookkeeper has been emailing the files to every peer who asks. She wants strangers to be able to find the thing on their own. The fit is to package it as a Claude plugin, which bundles skills, MCP connectors, commands and agents into one unit, and submit it to Anthropic's directory.

Once a plugin is published in the directory, people on Free, Pro, Max, Ultra, Team and Enterprise plans can find and add it. "Plugin structure and testing" in the Claude docs covers building one as a folder for other people to install, and "Publish to the directory" explains who can submit and what review involves. For a narrower audience, Team and Enterprise plans let her share a plugin with specific people or publish it to her organization.